**`rubric.text.content` format**

`initial_events.user_define_outcome.rubric.text.content` is the read-only string that holds a text rubric in the `anthropic_beta_deployment` data source of the Anthropic Terraform provider. A rubric says how to grade the outcome the agent produces. The content can be plain text or markdown, and the grader treats it as freeform text. The other form a rubric can take is a file reference, `rubric.file.file_id`.

```text
initial_events.user_define_outcome.rubric.text.content   (String)
```